A freelance video editor named Kwame remembers that a production studio sent him paperwork about ten days ago. He can't recall whether the email called it a contract, an agreement or an NDA, and he wonders how Claude could locate it.

The contract-review skill in Anthropic's Small Business plugin answers this with one search. It tells Claude to call `search_threads`, a tool of the Gmail connector that links Claude to a Gmail account, using a query aimed at recent emails with attachments:

```
Query: "has:attachment (contract OR agreement OR NDA OR MSA OR SOW) newer_than:14d"
```

The query has three parts. `has:attachment` keeps only emails carrying a file. The terms joined by `OR` let any one of the five words match, so Kwame's uncertainty about the wording doesn't matter. `newer_than:14d` limits the search to the last 14 days, which covers his ten-day-old message.